Anders edited `gateway.yaml` on his laptop, restarted the ECS service, and saw no change in behavior. He runs Claude apps gateway from the `examples/gateway/aws` bundle in the `anthropics/claude-code` repository, a working example rather than a supported production deployment.

The configuration is part of the image. The bundle's `Dockerfile` builds the runtime image from the prebuilt `linux-x64` binary and copies in the filled-in `gateway.yaml` and the AWS RDS certificate bundle. The config file contains no secret values, since every credential resolves at boot through `${VAR}` expansion. A config edit therefore means a rebuild under a new tag. The bundle's `setup.sh` automates this by tagging images with a hash of the file. When Anders re-runs it on his deployed service, he first sets `DESIRED_COUNT` to the service's task count, or the count resets to 1.